**Kicked off a dynamic workflow in Claude Code for a big migration. How do I see how far along it is?**

Use the `/workflows` command:

```
/workflows
```

It lists your dynamic workflow runs, both those still running and those that have completed. For progress, it shows the phase each run is in and how many agents have finished. A dynamic workflow in Claude Code is a script that runs many subagents (delegated Claude workers) and cross-checks their results, meant for jobs such as a 500-file migration or a codebase-wide audit. Because completed runs stay in the list, `/workflows` also tells you when your migration run is done.